The one-time Google authorization code is what a Vertex AI sign-in in Claude for M365, Anthropic's Office add-ins, returns to Anthropic's server at `pivot.claude.ai`. It arrives in the query string, so the server's request logs can record it. On its own, the code cannot be exchanged for a token, because the exchange requires the organization's OAuth client secret. For that reason the client secret must stay out of the query string of the add-in's manifest URL, where any credential reaches `pivot.claude.ai` on each load and is logged.